# Whose Account Claude Tag Acts Under

Claude Tag is Claude working inside Slack, and the identity it carries depends on where the conversation takes place.

In a Slack channel, or in a group DM that has Claude as a member, Claude does not act as any particular person. It works through service accounts that belong to it. An Owner of the organization provisions these, and the result is one account per system: the Claude app inside Slack, the Claude GitHub App on GitHub, and a service account in each remaining connected tool. Because the accounts are Claude's own, the record of its work points back to them. A message it posts appears under the Claude app, and a pull request it opens lists the Claude GitHub App as author, not the teammate who asked for the change.

One-to-one direct messages follow a different rule. When a user who has connected a Claude account messages `@Claude` privately, the session runs on that person's own claude.ai account and uses the personal connectors attached to it. An Owner who does not want this path available can switch DMs off across the whole organization.

Identity answers the question of which accounts Claude uses. It does not decide how Claude conducts itself in a channel. Standing custom instructions, plugins and channel memory shape that behavior, and they are configured apart from the identity. An admin who wants Claude to follow different standing instructions in a channel edits the custom instructions, while giving Claude an account in a new tool is part of provisioning the identity.